`<overview>A 50-word summary.</overview>` shows how a placeholder works in an XML example format for Claude. The words between the tags are not sample content to copy; they describe what belongs in that field, here a summary and its length. Other placeholders in Anthropic's competitor template set style or size in the same manner:

```text
<strengths>- Bullet points</strengths>
<strategy>A 30-word strategic response.</strategy>
```

The first calls for a bulleted list, and the second calls for a strategic response of 30 words.